Model choice affects two success criteria that developers might otherwise chase through prompting: latency, meaning how long a response takes, and cost. For a Claude application, switching to a different model can sometimes improve these more easily than prompt engineering can. The word "sometimes" matters, because this is a possibility to consider and carries no guarantee. Anthropic gives it as an example of a goal that prompt engineering does not always solve best.